**Base layers of the `research-agent` image**

The `research-agent` image, defined in the Claude Cookbook notebook "Hosting your agent" (May 22, 2026), packages a Python Claude Agent SDK agent. Its base is `python:3.11-slim` and its working directory is `/app`. One build step adds Node.js through the NodeSource `setup_20.x` script and then installs Claude Code globally, pinned to version 2.1.140.

```dockerfile
FROM docker.io/library/python:3.11-slim
RUN apt-get update \
 && apt-get install -y --no-install-recommends curl ca-certificates \
 && curl -fsSL https://deb.nodesource.com/setup_20.x | bash - \
 && apt-get install -y --no-install-recommends nodejs \
 && npm install -g @anthropic-ai/claude-code@2.1.140 \
 && apt-get purge -y curl \
 && apt-get autoremove -y \
 && rm -rf /var/lib/apt/lists/*
WORKDIR /app
```